**Q: Which code execution version mentions the time limit to Claude, and what distinguishes it from the others?**

That's `code_execution_20260521`, which states the per-cell time limit in the tool description. Code execution is a server tool on the Claude API, running on Anthropic's infrastructure, and its versions differ like this:

- `code_execution_20250522` is the legacy version and supports Python only.
- `code_execution_20250825` adds Bash and file operations.
- `code_execution_20260120` adds programmatic tool calling from within the sandbox.
- `code_execution_20260521` discloses the per-cell time limit.

For the two 2026 additions, new and old versions are both current, so pick according to whether you need the capability. Model support varies by version, and the three versions from `code_execution_20250825` onward need no beta header.